**Our retry handler deletes only the one thinking block named in the 400, then resends. The same conversation keeps erroring on later turns. Why?**

Two things are likely wrong. First, the Claude API's preserved-thinking check (on models like Claude Mythos 5.2 and Claude Haiku 5.5) accepts only a contiguous window of thinking blocks, so deleting one from the middle fails those after it. Strip from the rejected block onward, as a trailing run. If the history holds `role: "system"` messages or two same-role messages in a row, strip every thinking block instead.

Second, the strip has to be persisted. If it applies only to the retry, your next request replays the refused blocks from storage. Record it so that later requests send the same stripped history.